**Q: C# SDK, every call dies with the text below. What do I change?**

```text
"thinking.type.disabled" is not supported for this model. Use "thinking.type.adaptive" and to minimize thinking, set "output_config.effort" to "low".
```

That 400 `invalid_request_error` from the Claude API means the model you called has thinking always on, and your request tried to switch it off with `thinking: {"type": "disabled"}`.

Remove the field from the request. In the C# SDK it's named `Thinking`, as it is in the Go SDK; elsewhere it's `thinking`. With the field gone, the model runs with adaptive thinking and the error disappears. If you had disabled thinking to save time or money, follow the second half of the message and set `output_config.effort` to `low`.